**Legacy and modern systems compared**

Anthropic's Code Modernization Playbook contrasts legacy and modern systems on several points. The table summarizes its claims.

| Area | Legacy systems | Modern systems |
|---|---|---|
| Failures | An issue can cascade through the entire system | Failures are isolated to one service |
| Updates | Brittle systems need complete downtime | "Antifragile" systems grow stronger through controlled failure and continuous improvement |
| Method | Waterfall | Continuous integration and continuous deployment (CI/CD) pipelines with automated testing |
| Release rhythm | Monthly or quarterly | Multiple deployments per day |
| Languages and frameworks | Outdated | Support current practices and attract top talent |

To keep a service available when an individual component fails, the playbook says, modern architectures rely on three patterns: circuit breakers, retry logic and graceful degradation.

On performance, it credits modern runtime environments with garbage collection, just-in-time compilation and hardware optimization that legacy systems cannot match. On security, it points to maintenance: technologies that are actively maintained get regular updates and patches, and their vulnerabilities decrease significantly.

Automated testing in the modern pipeline covers more than whether the code works. According to the playbook, it also validates performance, security and compliance requirements.

Two further practices sit on the modern side. Infrastructure as Code (IaC) keeps environments consistent from development through production. GitOps makes changes to both code and infrastructure auditable and reversible.